**The file from the other thread isn't there**

Yusuf, an analyst, had Claude generate a scratch file while investigating a repository in one Slack thread. He opens a new thread, asks Claude to continue from that file, and learns it isn't in the workspace.

This follows from how Claude Tag runs. Each session runs in an isolated sandbox, a separate workspace with a standard set of preinstalled tools. Two Slack threads are two sessions with two separate sandboxes. A new session also starts with no repositories checked out and clones one when the request names it, so Yusuf names the GitHub repository in the first message of the new thread. If his work needs a tool outside the standard set, install commands in the repository's `CLAUDE.md` cover it, and Claude runs them when its work needs them.